The `fromEnv()` method of `AnthropicOkHttpClient`, in the Anthropic Java SDK, can draw on three kinds of credentials. These are the environment variable `ANTHROPIC_API_KEY`, the environment variable `ANTHROPIC_AUTH_TOKEN`, or a profile created by the Anthropic CLI command `ant auth login`. The Java line is identical whichever one is in place, and the resulting client can make Claude Managed Agents (beta) calls.

```java
var client = AnthropicOkHttpClient.fromEnv();
```